**Signs that one request is too small for the turn**

A report from Claude ends mid-sentence. A tool call in a long response is never completed. A turn has more to write, or needs longer to write it, than a single Claude API request permits. Each of these points to the same feature, which allows the assistant turn to pause and then finish in a later request. That feature is Resumable Messages, available in beta.